Windsor Search Ads is the name of the connector included in Windsor.ai for Search Ads, a Claude marketplace plugin made by Windsor.ai. The connector connects to `mcp.windsor.ai`. It ships in the plugin together with skills, slash commands and an agent for reporting on and managing search ads in Google Ads, Microsoft Ads (Bing Ads) and Yahoo! JAPAN Ads.